**Ops is asking whether our Claude ticket routing service has to be publicly reachable. We want the ticketing tool to notify us of tickets. Yes or no?**

Yes. Having the ticketing tool notify your code is the push-based approach, and it needs you to expose a public endpoint. The support ticket system triggers your code by sending a webhook event to the routing service, and the service then classifies the ticket's intent with Claude and routes it. In return for the endpoint, you get the more web-scalable of the two integration approaches. The other approach is pull-based: your code fetches the latest tickets on a schedule, which is easier to implement but sensitive to how often it pulls.